A RAG system, meaning one that uses retrieval augmented generation, passes information from an external knowledge base into a language model's context window at runtime. The model is not necessarily the component that retrieves this data. It can be, however: when a model such as Claude has tool use and a retrieval function, it is able to fetch the data itself.